Chart selection, Python visualization code patterns and design principles are the subject of the `data-visualization` skill. Data profiling, quality assessment and pattern discovery fall under `data-exploration`. For SQL best practices across dialects, common patterns and performance optimization, the relevant skill is `sql-queries`. Anthropic ships these three skills in the Data Analyst plugin within the anthropics/knowledge-work-plugins repository.